SaaS vendors change their products, which is usually fine, but sometimes they deprecate the thing the customer bought. To cover that case, Claude looks at whether material degradation gives a termination right, only notice, or no restriction at all; how much notice precedes deprecation of features the team depends on; and whether a replacement feature is offered at the same price tier or a higher one. This check appears in the saas-msa-review skill of the commercial-legal plugin in Anthropic's claude-for-legal repository.